HTTP 404 on the Claude API request that finds versions of Anthropic's zero data retention (ZDR) eligibility list (beta `platform-efs-attestation-2026-11-05`) can be normal or can point to a setup problem. It is normal when your customers ("end customers") apply to Anthropic directly, because then your company doesn't get the list. Otherwise, confirm that your company accepted the Platform Zero Data Retention terms and that the credential comes from the organization serving your end customers. Access can take a few minutes. Go to your account team if the error continues or if the response's `data` list is empty.